Before a revised employee handbook is published, the cross-references and state supplements should be updated and the version number and date changed. If a benefit is being reduced, notice or consideration should be addressed, and the acknowledgment process is covered where one is required. These five items form the ready-to-publish checklist at the end of the output from `handbook-updates`, a skill in Anthropic's employment-legal plugin.